**Ordinal in the Claude marketplace**

Ordinal appears in the Claude marketplace as a connector whose tagline reads "Create, schedule, and measure LinkedIn content for B2B teams". B2B stands for business-to-business. The listing calls Ordinal "the LinkedIn-first social media platform for B2B teams", which places LinkedIn at the center of the product.

The connector's purpose is to let Claude work inside a user's Ordinal workspace. According to the listing, that covers two stretches of work: the path from an idea to a published post, and the path from a published post to its results. Both can be handled without leaving the conversation with Claude.

Access follows the user's own account. Claude signs in through the user's Ordinal account, and it acts only on workspaces that the user can already access in Ordinal. A workspace closed to the user is therefore closed to Claude as well.

The work is carried out through 24 listed tools. Each name begins with the prefix `ordinal_`, followed by one of four verbs (create, get, list or manage) and then an object. Three examples show the pattern:

- `ordinal_get_workspace_context`
- `ordinal_get_linkedin_profile`
- `ordinal_list_subscribers`

Of the 24 names, three use create, six use get, ten use list and five use manage.